An enterprise architect at a manufacturing firm has been told that the company will adopt Claude. Her team already buys many services through a cloud vendor, and she must recommend whether to get Claude that way or go straight to the company that makes it.

This decision is the choice of a deployment model, and Anthropic's on-demand webinar "Enterprise Readiness: A CISO's Guide to Deploying Claude" lists it among its topics. The session covers the trade-offs between using Claude directly from Anthropic and using it through a cloud provider. It looks at how each option affects three things: data handling, identity, and which controls the organization owns.

For her recommendation, the architect can compare the direct route and the cloud-provider route under those same three headings. Anthropic's Dor Fledel and Belinda Neal walk through the rollout guidance in the webinar.